**How do I find out why Anthropic turned down my storage request?**

*My Java code fails when it tries to register a bucket, and I'm not sure what to log. We have a Rust version of the same tool as well.*

Log the error's text in Java. When the Admin API refuses a request for customer-owned storage in Enterprise Frontier Safeguards (EFS, in beta), the SDK call fails, and the error's text contains the complete response body. Inside it, `error.details.error_code` names the reason, for example `organization_not_eligible`. The Python, TypeScript, C#, Go, PHP and Ruby SDKs behave like Java here.

Your Rust tool needs different handling, because the Rust error's text omits the body. Call `error_code()` on the API error to get the code.